**Q: My customers keep asking how Enterprise Frontier Safeguards works for them. Can I just send them Anthropic's FAQ and be done?**

That FAQ won't fit their situation. The Enterprise Frontier Safeguards FAQ leaves out companies that receive Enterprise Frontier Safeguards (EFS) through a platform like yours.

Several things run through you in that arrangement. Your platform is the customer's contact for Safety Cases, even when the customer holds their own bucket and reviews cases themselves. Access Transparency records arrive in your Compliance API Activity Feed and aren't sent directly to customers. Emails about a failed key or bucket usually reach your organization too. Expect to explain these points to customers yourself.